In a code review for a crossword-clue generator, someone proposes giving the Claude client its own certificate handling, "just to be thorough." Nothing about the app's connections is failing.

The Anthropic Java SDK does allow custom HTTPS/SSL configuration. `AnthropicOkHttpClient.builder()` has three methods for it: `sslSocketFactory()`, `trustManager()` and `hostnameVerifier()`.

```java
import com.anthropic.client.AnthropicClient;
import com.anthropic.client.okhttp.AnthropicOkHttpClient;

AnthropicClient client = AnthropicOkHttpClient.builder()
    .fromEnv()
    .sslSocketFactory(yourSSLSocketFactory)
    .trustManager(yourTrustManager)
    .hostnameVerifier(yourHostnameVerifier)
    .build();
```

The three `your...` variables represent implementations that the application supplies. Most applications should not call these methods and should rely on the system defaults. Those defaults include special optimizations, which can be lost when the implementations are modified. The crossword app has no concrete need for different behavior, so the reviewer's answer is to drop the three lines and keep `fromEnv()` followed by `build()`.